A test suite that faked Claude API responses under `anthropic` Python SDK 0.x can lose that interception after the move to 1.x, with nothing announcing the loss. The cause is the transport change: the mocks patch `httpx`, while SDK 1.x sends its requests through the fork `httpx2`. Tests in this position need edits that keep them meaningful. The signs of `httpx`-based mocking are `MockTransport`, `vcr`, `respx`, and `pytest_httpx` or `httpx_mock`, and a count per file shows where they are concentrated:

```bash
rg -c -F -e MockTransport -e vcr -e respx -e pytest_httpx -e httpx_mock
```